The Motley AI plugin gives Claude a governed semantic layer over a business database that the user has connected. That layer has three parts: shared metric definitions, dimensions and table relationships. A metric definition fixes how a measure such as revenue or active customers is defined. The plugin is listed in the Claude marketplace, and its listing says Claude draws on these definitions when answering questions.